**Where do I paste the demo account login so Anthropic's reviewers can try my connector?**

Nowhere in the form. Don't put credentials in the Claude Connectors Directory developer portal. If your listing goes to Verified review, the review for the **Verified** label, a reviewer asks you for test access by email.

The Test & launch step wants something else: your confirmation that you've run every tool yourself. Either of two methods counts. You can run the tools through MCP Inspector, or add your server to Claude as a custom connector and call each tool from a conversation. Cover all of the tools before you confirm.